**Prompting a fresh page read**

Getting a supported model like `claude-sonnet-5-6` to re-read a webpage whose element tags have expired is a job for your executor, because the Claude API cannot tell that a tag is outdated or was never issued. When the lookup for an incoming `ref` finds nothing, answer the call with `is_error: true` and text such as `Error: ref_3 is stale or not found on the current page. Re-read the page to get fresh references.` The browser use tool (`browser_toolset_20260801`) calls this case a stale or unknown reference.